With `maxTokens` at 8000 on a pre-4.6 Claude model, a valid thinking budget is anything from 1024 up to 7999. The floor is fixed at 1024 and the budget must be less than `maxTokens`, so a value equal to it is not allowed. Those older models get thinking in the Claude API Java SDK from `ThinkingConfigEnabled`, which carries the budget. On Opus 4.6 and Sonnet 4.6 it is deprecated; on Opus 4.7+, Sonnet 5+ and Fable / Mythos 5/5.1/5.2 it returns a 400.

```java
.maxTokens(8000L)
.thinking(ThinkingConfigEnabled.builder().budgetTokens(2048).build())
```